A startup's only in-house lawyer has inherited a master services agreement that several people amended over the years. Some clauses point to sections that seem to have moved, and she has to tell the founders in clear terms what a proposed change would affect. Definely's listing in the Claude marketplace presents its MCP server, the server that gives AI assistants the plugin's tools, as suited to both jobs. The listing says to use it "to catch broken links and inconsistencies, explain impacts clearly, and ground legal reasoning in contract topology, not just text." Topology here refers to how the parts of a contract connect to one another. Definely's stated basis for these uses is the server's live, deterministic access to contract structure, which includes validating cross-references and mapping dependencies.